# Decision guide: which Get Work Item request fits your platform

Get Work Item is the beta endpoint that fetches one work item, a unit of work in a self-hosted environment. The path always ends in `/v1/environments/{environment_id}/work/{work_id}`, while the host and the authentication depend on where you reach Claude. Two credentials are never the right choice, since the endpoint refuses the environment key and the work item's `secret`.

**You call the Claude API directly.** Send a Claude API key as a bearer token to `api.anthropic.com`.

```bash
curl https://api.anthropic.com/v1/environments/$ENVIRONMENT_ID/work/$WORK_ID \
    -H 'anthropic-version: 2026-10-21' \
    -H 'anthropic-beta: managed-agents-2026-04-01' \
    -H "Authorization: Bearer $ANTHROPIC_API_KEY"
```

**You use Claude Platform on AWS.** AWS credentials replace the Claude API key. The host includes your region, curl signs the request through `--aws-sigv4`, and the session token and workspace ID go in headers.

```bash
curl https://aws-external-anthropic.$AWS_REGION.api.aws/v1/environments/$ENVIRONMENT_ID/work/$WORK_ID \
    -H 'anthropic-version: 2026-10-21' \
    -H 'anthropic-beta: managed-agents-2026-04-01' \
    --aws-sigv4 "aws:amz:$AWS_REGION:aws-external-anthropic" \
    --user "$AWS_ACCESS_KEY_ID:$AWS_SECRET_ACCESS_KEY" \
    -H "x-amz-security-token: $AWS_SESSION_TOKEN" \
    -H "anthropic-workspace-id: $ANTHROPIC_AWS_WORKSPACE_ID"
```

**You use Claude Models on Google Cloud (Anthropic managed).** The bearer token comes from `gcloud`, and both the project and the workspace ID are part of the URL.

```bash
curl https://claude.googleapis.com/v1/projects/$ANTHROPIC_GOOGLE_CLOUD_PROJECT/locations/global/workspaces/$ANTHROPIC_GOOGLE_CLOUD_WORKSPACE_ID/invoke/v1/environments/$ENVIRONMENT_ID/work/$WORK_ID \
    -H 'anthropic-version: 2026-10-21' \
    -H 'anthropic-beta: managed-agents-2026-04-01' \
    -H "Authorization: Bearer $(gcloud auth application-default print-access-token)"
```

The workspace is therefore named differently in each command. The AWS request passes it in the `anthropic-workspace-id` header, the Google Cloud request places it after `workspaces/` in the path, and the direct Claude API request shown here does not name one.